On Microsoft Foundry, Amazon Bedrock, Amazon Bedrock (bedrock-runtime) and Claude Models on Google Cloud (Google managed), a single API is listed for letting Claude think before it answers: the Messages API. A second option appears only on Claude Platform on AWS, the Claude API and Claude Models on Google Cloud (Anthropic managed), and there it covers all models. That second option is Managed Agents, which keeps thinking on at all times.